**claude-2 in the TypeScript SDK examples**

claude-2 was the model that the API examples of the Anthropic TypeScript SDK (anthropic-sdk-typescript) referenced after version 0.5.4, released on 2023-07-11. The change applied to the examples, updating which model they named. Version 0.5.4 had one other feature, on the client side: support for passing a custom `fetch` function.